An oncologist is sure that an earlier drug in the same class failed for a well-known reason, yet the forecast for a new trial never mentions it. None of the files she supplied describe that failure, and her run had no outside sources.

The omission follows a rule in the sources reference of Anthropic's Clinical Trial Forecast skill, `clinical-trial-forecast/reference/sources.md` in the anthropics/life-sciences repository: "A fact with no source you can cite does not go in." Each fact needs an inline citation, which is an NCT trial id, a PubMed id, a DOI or a URL. The skill also tells Claude never to fill a gap from memory as if it came from a source. What is missing goes in the `gaps` field, and when a specific paper would settle the point, it goes in `paper_requests`.